"Commerce agent" is the Anthropic use-case guide to open when the project is a shopping agent or a merchant agent built with Claude. The guide builds these agents from an open-source blueprint, which gives a developer a starting point for either kind. That blueprint runs on the Messages API, the Claude Agent SDK, and Claude Managed Agents, the three paths for building with Claude.